The ZDR (zero data retention) status of Claude Managed Agents, a beta feature of Claude Platform, is "not eligible." One arrangement falls outside that rule: self-hosted Managed Agents under Legacy ZDR. For every other use of the feature, ZDR does not apply. Sessions are stateful resources, and each session's transcript stays stored until you delete it.